Three questions matter when an application returns earlier reasoning to the Claude API. Are `system`, `tools` and every prior message still the same as when the reasoning was produced? Can the model now handling the request read output from the model that wrote it, given that only some pairings work? And, for those models whose reasoning is account-bound, does the account qualify? Preceding content, model and account are what a thinking block is tied to on Claude models with preserved thinking.